**Anrok plugin: certificate tools**

The Anrok plugin for Claude provides five tools, or named operations, that deal with certificates. Exemption certificates are one of the kinds of Anrok tax data that the plugin can read, and uploading a certificate is one of the actions it can take. The certificate tools are:

- `create_certificate`
- `create_certificate_request`
- `get_certificate`
- `list_certificates`
- `archive_certificate`

Of the plugin's 24 listed tools, `archive_certificate` is the only one whose name begins with `archive_`.